**Q: Do I have to rerun the setup for Matt Pocock's Skills every time I start working?**

No. Setup for the Matt Pocock's Skills plugin, a Claude marketplace collection of 21 agent skills, is done once per repo. The command is:

```
/setup-matt-pocock-skills
```

Running it configures two things for that repo: issue tracking and documentation paths. Because the step is per repo, a second repo needs its own run of the same command. After setup, the listing says to go on to the individual skills, such as `/grill-me` for stress-testing a decision or `/to-tickets` for splitting plans into trackable tickets.